**A collection script that misses half the sessions**

Anselm wrote a script that gathers session folders from employee laptops by matching names that start with `local_`. It finds older sessions but skips recent ones. His quick fix, matching any eight-character name anywhere in the tree, picks up folders that aren't sessions at all.

In Claude Desktop on third-party (3P), each task or Chat conversation on the device has a working directory under `local-agent-mode-sessions/`. Backup, collection, or endpoint tooling should match two names:

* The first eight characters of the session's UUID, such as `9f8e7d6c/`, which a new session gets.
* `local_<uuid>/`, used when the eight-character name is already taken, and kept by directories that an earlier Claude Desktop version created.

Parent directories can also have eight-character names, which explains the false matches. Anselm limits the search to the directory that holds the `local_<uuid>.json` files.